Housekeeping lifecycle rules tidy an Amazon S3 bucket used as customer-owned storage for Enterprise Frontier Safeguards (EFS, in beta). They work on three timers. Old object versions under the `slab/` and `media/` prefixes are deleted after 3 days. Multipart uploads that never completed are stopped after 7 days. Inventory reports, which S3 Inventory delivers to the same bucket, expire after 14 days. One more rule removes leftover delete markers.